**Q: I'm new to this. If I build on Claude Managed Agents and want it to use our MongoDB Atlas data, which parts do I have to run myself? Do I need a server for the agent?**

You do not run the agent. In Claude Managed Agents (CMA), Anthropic hosts both the agent loop and the sandbox the agent works in, and that hosting is what "Managed" in the name means.

When you connect a database such as MongoDB Atlas, the only thing you host is the data path, meaning the piece that carries queries and results between the agent and MongoDB. In the recommended setup, that piece is a custom tool handled by your own application: your process runs the query with pymongo and posts the result back. The MongoDB credential stays on your side of the boundary.